Reference-to-video (r2v) generation with Seedance 2.0 is switched on in QuickDesign's command-line tool by supplying at least one `--reference-image` flag. UGC videos have a different rule: a job with `--provider ugc` must include `--image` and `--audio` together. The four provider values are `sora2`, `kling`, `seedance` and `ugc`. Alongside `--prompt`, the output can be shaped with `--duration`, `--aspect-ratio` and `--resolution`, then polled with `--wait` and saved with `-o path`. All of these flags belong to one command of the QuickDesign CLI (`@quickdesign/cli`), `quickdesign video generate`.